A `permission_policy` object in Claude Managed Agents controls how a tool's calls are approved, and its `type` has three possible values. `always_allow` lets the tool execute automatically. `always_ask` pauses the session until the client approves. `auto` has the server evaluate every call and then run it, deny it, or pause it for approval. The setting covers the built-in agent toolset, MCP toolsets and custom tools. Since your application executes a custom tool, it must act on the outcome itself.

```json
{ "permission_policy": { "type": "always_ask" } }
```